# Tuning the wrong server for a timeout

A zoo's developer sees time-related label results on some keeper-schedule uploads and starts profiling the zoo's own handler. That handler is an AI security server for Inference hooks (Claude Enterprise only), and the results arrive inside file frames from file checks, which are in beta.

The result describes Anthropic's read of the file's Microsoft Purview labels, already recorded in the frame when it arrives. With `sensitivity_labels.type` set to `not_checked`, the named reasons are:

- `time_limit`: the read ran out of time. Anthropic waits 1 second for labels.
- `not_supported`: the upload route doesn't read labels.
- `failed`: the read failed, Anthropic skipped it, or Anthropic couldn't rely on the answer.

A `null` reason means none of these fits. No `labels` list comes with `not_checked`, so the handler's real job is to choose an allow or deny verdict for an upload whose labels are unknown.